New smart-home integrations ship every week at a home automation company, and its voice assistant's tool list grows while customers have conversations open on Claude Fable 5.2. The team currently freezes releases until old chats end, so that stored reasoning isn't rejected.

Claude Fable 5.2 has preserved thinking, and the Claude API runs a prefix check on thinking blocks sent back to it: `system`, `tools`, and earlier messages must match what came before each block originally. Editing `tools` normally fails that check. One exception fits this case. A tool marked `defer_loading: true` that nothing has referred to doesn't count as a change, because it isn't in Claude's context until something refers to it. New integrations added that way leave existing thinking valid. The exception has two conditions, deferred and unreferenced, and it doesn't cover a tool that something has already referred to.